**Is Claude Managed Agents HIPAA eligible? If the whole product isn't, could a smaller piece like session threads be?**

The answer is no on both counts. Claude Managed Agents, which is in beta, is not eligible for HIPAA, and that status applies to all of its sub-features. Session threads, the per-agent threads in a multiagent session, are one of those sub-features, so using them alone doesn't change the result. The data handling status applies to these endpoints:

* `/v1/agents`
* `/v1/sessions`
* `/v1/environments`

HIPAA is listed separately from zero data retention. ZDR has an exception for self-hosted Managed Agents under Legacy ZDR, while the HIPAA status is simply not eligible.